Google Analytics Skills by PaidSync.ai is a plugin listed in the Claude marketplace. It gives Claude a set of skills for working with Google Analytics 4 (GA4). The skills cover auditing a GA4 property, checking key events, diagnosing drops in traffic, assessing the quality of paid traffic and writing recaps of results. The plugin also handles tracking fixes, which according to its listing apply to key events, custom dimensions, data retention and the link between GA4 and Google Ads.